**Q: I've written the five required sections of our Claude apps gateway's `gateway.yaml`. Do I also have to list models somewhere, or can I skip that?**

Often you can skip it. The `models` block in the Claude apps gateway is optional. It holds a model list that the admin curates, which the gateway serves at `/v1/models` and uses to translate a model ID into the ID that each upstream (the provider that inference is sent to) expects.

The block becomes required in three situations:

* You use Amazon Bedrock in a non-US region or in an AWS GovCloud (US) region.
* You route to Amazon Bedrock provisioned-throughput ARNs.
* You use Microsoft Foundry deployment names.

If any of those describes your deployment, add a `models` block that maps each model to its ID on that upstream.